**A model gateway that accepts calls above 64 MiB**

Only one situation justifies letting a self-hosted Claude Managed Agents server put more than 64 MiB of messages into a model call: a model gateway that takes larger calls. Elsewhere the default of `67108864` bytes should stay. When messages overflow the cap, images and PDFs are dropped first and summarizing comes next, and a session whose messages remain too big is ended. The cap is configured as `limits.max_model_request_bytes` or through `CMA_LIMITS__MAX_MODEL_REQUEST_BYTES`.